**`'streamingTransporter'` for a per-request `createStream()` timeout**

`'streamingTransporter'` is the option that carries a per-request timeout for `createStream()`, the streaming call of the Claude API PHP SDK. `'transporter'` is ignored in that position. The Guzzle client it holds needs `'stream' => true`, and the timeout then bounds only the wait for the response to start.

```php
use GuzzleHttp\Client as GuzzleClient;

$options = [
    'streamingTransporter' => new GuzzleClient(['timeout' => 5.0, 'stream' => true]),
];
// pass as requestOptions: $options to createStream()
```